**Using AWS credentials to fetch a memory from the command line**

Someone holding an AWS access key ID, secret access key, and session token can read a memory (a text document in a memory store) from the Claude API on Amazon Bedrock by signing the request with AWS SigV4. The region variable appears in both the hostname and the signing argument:

```bash
curl https://bedrock.$AWS_REGION.amazonaws.com/anthropic/v1/memory_stores/$MEMORY_STORE_ID/memories/$MEMORY_ID \
    -H 'anthropic-version: 2026-10-21' \
    -H 'anthropic-beta: managed-agents-2026-04-01' \
    --aws-sigv4 "aws:amz:$AWS_REGION:bedrock" \
    --user "$AWS_ACCESS_KEY_ID:$AWS_SECRET_ACCESS_KEY" \
    -H "x-amz-security-token: $AWS_SESSION_TOKEN"
```

This is the documented curl call for the beta Retrieve a Memory endpoint.